Patient data in clinical trials or real-world evidence may bring privacy frameworks into play once AI touches it. In the United States one such framework is HIPAA, and in Europe it is GDPR. The wording is conditional, since these rules "may apply," and it comes from the discussion of clinical research privacy in Anthropic's Enterprise AI Transformation Guide for Life Sciences.